A logistics company runs its own Model Context Protocol (MCP) server, written from scratch without any official SDK. The platform administrator checks it with a few home-made scripts and has no number to show colleagues who ask how closely it follows the protocol. He assumes that the project's shared tests are reserved for official libraries.

The MCP conformance suite, which expresses the specification's normative requirements as executable checks, is open to him. According to SEP-2484 (created 2026-03-27), the suite is not restricted to official SDKs. Any implementation may run it and report a compliance percentage, whether it is an official SDK, a community SDK or a custom deployment.

His server counts as a custom deployment, so he can run the conformance suite against it and report the resulting percentage. A hobbyist maintaining a community SDK has the same option.